Error handling that covers only the four method-specific 403 codes of List Slack Workspaces is incomplete. A request to `GET /v1/organizations/claude_tag/slack_workspaces`, the beta Claude API method that lists an organization's set-up Claude Tag Slack workspaces, can fail in ways that those four codes do not describe. Like every method of the Claude API, it can also respond with the general HTTP errors.